**Creating and updating lists from Claude**

Making a list, changing one and putting a contact on one correspond by name to three tools: `create_list`, `update_list` and `add_contact_to_list`. Looking lists up corresponds to `list_lists` and `get_list`, and a contact's memberships to `get_contact_list_memberships`. The connector that supplies all six to Claude is ActiveCampaign, which appears in the Claude marketplace at claude.com/marketplace/plugins/activecampaign-connector.